New users of Claude Cowork, where people delegate multi-step tasks to Claude, can begin with useful workflows ready on their first day and avoid building everything themselves. An enterprise admin arranges this by seeding the organization's private plugin marketplace, where that applies. Two more jobs should be finished ahead of launch: setting distribution policies and pre-approving what will be offered. All of this work concerns plugins, the feature for curating Cowork across an organization.